**When repository automation doesn't fire in Claude Tag**

A team might clone its GitHub project into a Claude Tag session and notice that its hooks never execute, or that the contents of its MCP configuration file have no effect. Neither is a malfunction. Claude Tag loads a repository's project context files and its skills, but it excludes two items: hooks in `.claude/settings.json` aren't run in the session, and `.mcp.json` isn't loaded under any circumstances. Work handed to Claude Tag shouldn't depend on either file taking effect.